**What stops an unattended computer use agent from running up my bill overnight?** *It'll run with nobody watching, and that makes me nervous.*

Put an iteration limit in your agent loop, the cycle in which Claude requests actions and your application returns results. Each pass calls the Claude API, so a potential infinite loop could cause unexpected API costs. Anthropic's simplified Python sample builds the cap into its signature:

```python
def sampling_loop(model: str, messages: list[MessageParam], max_iterations: int = 10):
    for _ in range(max_iterations):
        ...
```

The loop therefore has two exits. The normal one comes when Claude responds without requesting any tools, which marks task completion. The safeguard comes when the pass count reaches `max_iterations`, which defaults to 10 in the sample.